**Q: I've connected an external service to my Claude Code plugin over MCP, but I'm unsure how to structure things around it. Are there established designs?**

Three are described in the mcp-integration skill of the plugin-dev plugin (anthropics/claude-plugins-official). The Simple Tool Wrapper is a command that uses MCP (Model Context Protocol) tools with user interaction; it suits adding validation or preprocessing before MCP calls. The Autonomous Agent is an agent that uses MCP tools on its own, for multi-step workflows without user interaction. The skill's example, `data-analyzer.md`, queries data via `mcp__plugin_db_server__query`, analyzes the results and generates an insights report. The Multi-Server Plugin puts several MCP servers in one configuration, such as `github` and `jira` entries, for workflows spanning multiple services.